# Design note: direct API access as a second, narrower policy

**Setting.** Claude Code self-hosted runners on Kubernetes that use the self-hosted Agent Proxy (public beta) carry the label `egress: agent-proxy`. The `claude-runner-egress` NetworkPolicy selects that label and allows outbound traffic to the proxy alone.

**Requirement.** Operators should be able to reopen direct Anthropic API access quickly. Runners that register directly need it, and so does a rollback of the proxy.

**Mechanism.** Network policies add up, so access opens through an additional policy while the original stays as it is. The new one is a copy of the `ipBlock` form of the egress policy, the form that names its destination by CIDR, with these values:

| Field | Value |
| :- | :- |
| `name` | `claude-runner-direct-api` |
| `podSelector` | `direct-api: "true"`, the sole `matchLabels` entry |
| `cidr` | The Anthropic API's IPv4 inbound range |
| `port` under `egress` | `443` |

**Scope.** Only runners that need the path start with the extra label and an `api.anthropic.com` entry in `hostAliases`. Both labels stay on them:

```yaml
metadata:
  labels:
    egress: agent-proxy
    direct-api: "true"
```

**Cost.** The opening serves sessions as well as the runner: while it exists, sessions can reach the Anthropic API directly. The additive behavior carries a related risk, since any other policy that allows runner pods more also loosens the rule and has to be removed. All of this assumes a network plugin that enforces ingress and egress policies, IPv6 included.

**Exit condition.** Close the access when each runner that it covers registers through the proxy and passes the token check. Delete the policy, take the label and the hosts entry out of the pod template, and replace the covered runners to cut any connections that stayed open.